**Q: What does a Legacy ZDR workspace need special approval from Anthropic for?**

Two things call for extra approval on Legacy ZDR (Zero Data Retention).

The first is a Claude model that requires data retention. It works in a Legacy ZDR workspace only if Anthropic has authorized your organization to use that model under Legacy ZDR. Without the authorization, requests to the model fail.

The second is the Cyber Verification Program. Using it with Legacy ZDR takes a data retention exemption that covers the program.

For the model case, one alternative is to send those requests from a workspace on Enterprise Frontier Safeguards (EFS), which is in beta.